**A member's effective limit in Claude Enterprise comes from their seat tier. Can I DELETE that `spend_limit_id` to get rid of it?**

Not with this endpoint. `DELETE /v1/organizations/spend_limits/{spend_limit_id}` in the Spend Limits API removes per-user overrides, the limits set on one individual member. Rows at the seat-tier, group, or organization level can't be deleted through it; those defaults are configured in claude.ai settings.

When you do delete an override, the member falls back to whichever seat-tier, group, or organization default they inherit. In the Python SDK:

```python
import anthropic

client = anthropic.Anthropic()

deleted = client.beta.organization.spend_limits.delete(
    "spl_01RsTuVwXyZaBcDeFgHiJk"
)
print(deleted.id)
```

Deleting requires an Enterprise Admin API key with the `write:spend_limits` scope, and the API is available only to Claude Enterprise organizations.